Marisol, a backend developer, is an hour into a refactor with Claude Code when she has to pick up her kids. Claude may still need a decision from her, and she doesn't want the work to stall until tomorrow.

Claude Code offers two ways to keep a long task moving while she's away: Remote Control and a cloud session. Either one lets her check progress and answer Claude from her phone or a browser. They differ in where the work runs. Remote Control keeps the session on her own machine, while a cloud session runs on cloud infrastructure. That location decides what Claude can reach and what happens when she closes her laptop. To choose, Marisol should ask what Claude will need for the task and where those things live.